A Messages API loop that restricts web access repeats its settings with each request. Migrating to Claude Managed Agents (beta) turns them into one-time configuration, though `cache_control`, `citations`, and `max_uses` cannot come along. The four fields that carry over unchanged are `user_location`, `max_content_tokens`, `blocked_domains`, and `allowed_domains` (in Java and PHP: `userLocation`, `maxContentTokens`, `blockedDomains`, `allowedDomains`). They go on the `web_search` and `web_fetch` entries in the agent toolset's `configs` array.